**Q: I run a small shop and keep my own books. Intuit Accountant Suite is the Claude plugin meant for me, isn't it?**

No, the listing points you somewhere else. The Intuit Accountant Suite entry in the Claude marketplace ends with the line "Running a small business? Use Intuit QuickBooks instead." The Intuit Accountant Suite plugin is described in terms of work on client books: it brings those books and firm permissions into Claude, and it lets a user switch between clients in one conversation with the same role-based access. As someone running a small business, you are among the people the listing directs to Intuit QuickBooks.